An owner who finds an unexpected USD 70 monthly Zapier bill blames the integration, and is not wrong to. To head that off, Claude is instructed to tell the owner up front roughly how many Zapier tasks a day the connection will use and which pricing tier that volume falls in, so the owner can decide whether it is worth it before anything is built. Both the USD 70 example and the instruction appear in build-connector, a skill in Anthropic's Small Business plugin.